**Printing message batches in Java with no paging code**

A script that prints message batches from the Claude API does not have to track where one page stops and the next begins. Starting from the `BatchListPage` that the list call returns, the Anthropic Java SDK can supply the items one after another and load further pages by itself:

```java
BatchListPage page = client.messages().batches().list();
page.autoPager().stream().limit(50).forEach(batch -> System.out.println(batch));
```

A for-each loop over `MessageBatch` items works on the same object. The method responsible in both cases is `autoPager()`.